**What is owed, in and out, on a Zoho ledger**

Payables for a Zoho Books business can be shown only as open commitments, since the connector exposes neither a bill object nor vendor payments. Claude combines open results from `list_purchase_orders` with `list_expenses` filtered by `status=unbilled`. On the receivables side, per-customer amounts come from `outstanding_receivable_amount` in `list_contacts` called with `filter_by=Invoice.OverDue`, and aging buckets come from sorting `list_invoices` results with `status=overdue` by `due_date`. The report-builder skill in Anthropic's Small Business plugin defines this approach.